**Questions about getting more diagnostic detail from Claude Code**

*My `/context` output shows categories but not the individual items. Why?*

`/context` reports what fills the session's context window. In fullscreen mode it collapses the per-item breakdown. Run `/context all` to see the items expanded.

*Can I check my installation without opening a session?*

Yes. From the terminal, `claude doctor` prints diagnostics for the installation and settings, and it identifies invalid settings files. It only reads and reports. The in-session `/doctor` command goes further: it is the full checkup, and it proposes fixes.

*How do I have Claude look into a problem itself?*

Type `/debug` followed by a description of the issue, for example:

```text
/debug my hook isn't firing
```

Debug logging is enabled for that session, and Claude is prompted to work out the cause using the log output and settings paths.

*`/mcp` lists my MCP server as connected, yet it has zero tools. Did it crash?*

No. That state means the server launched successfully but isn't sending back a tool list. Choose **Reconnect** in `/mcp` before anything else.

*Reconnecting left the count at zero. Where is the server's own error output?*

Start Claude Code with MCP debugging turned on:

```bash
claude --debug=mcp
```

The server's stderr is recorded in the debug log, found at `~/.claude/debug/<session-id>.txt`.